# Worked Example: Reviewing Two Designs From a Binder Gauntlet Run

Suppose a reviewer opens `dossier.md` after running Binder Gauntlet, the skill in Anthropic's life-sciences repository that designs and checks de novo miniprotein binders. The caveats in the skill's `references/honest-limits.md` guide each judgment below. The two designs are hypothetical.

**Design A has high confidence but sits in an unintended pose.** The pose is the way the binder is positioned on its target. The score looks good, yet the verdict is a failure: "A design that is confidently predicted in a pose other than the designed one has failed this check even if its confidence is high."

**Design B is in the designed pose, and the predictors agree.** The reviewer records this as correlated evidence. Each number in dossier sections 1–5 is the opinion of a structure predictor, and the checking and design predictors learned from one shared public structure database. Their agreement does not amount to independent replication.

**Design B was picked with a consensus rule.** When such a rule has been used to select designs, the dossier carries an added sentence: "Because this rule was used for selection, it is part of the objective for the final set and no longer an independent check." The reviewer therefore does not count Design B's passing of the rule as separate support.

**Design B appears on no flag list.** The reviewer turns to section 9 of the dossier, "Not checked", which lists everything the dossier does not cover. The file warns that absence from the flag lists "is not evidence of absence", so an unflagged design has not been cleared of risk.